Tagging Claude is the first thing that Claude Academy's "Introduction to Claude Tag" course teaches, but a tag is not the only way to get a reply in Claude Tag. A team can also let Claude respond when nobody has tagged it. The course calls this behavior proactivity and treats it as one of the ways a team shapes how Claude works in its channels.